**Design note: least privilege for a job that replaces vault credentials**

*Goal.* A scheduled job on Claude Platform on AWS adds a fresh credential to an existing vault, confirms that it is listed, and removes the old one. A vault is the container resource, and credentials are the entries under `/v1/vaults/{id}/credentials`. Access is governed by AWS IAM actions prefixed `aws-external-anthropic`.

*Available actions.* Six apply to vaults: `CreateVault` for `POST /v1/vaults`, `ListVaults` for `GET /v1/vaults`, `GetVault` for `GET /v1/vaults/{id}`, `UpdateVault` for `POST /v1/vaults/{id}`, `ArchiveVault` for `POST /v1/vaults/{id}/archive`, and `DeleteVault` for `DELETE /v1/vaults/{id}`.

*Calls the job makes.*

```text
POST   /v1/vaults/{id}/credentials        UpdateVault
GET    /v1/vaults/{id}/credentials        GetVault
DELETE /v1/vaults/{id}/credentials/{id}   UpdateVault
```

*Decision.* The job receives `UpdateVault` and `GetVault` only. It already knows the vault ID, so `ListVaults` is unnecessary. `CreateVault` and `DeleteVault` act on whole vaults and play no part, because every write to an individual credential, whether create, update, archive or delete, maps to `UpdateVault`.

*Limits on verification.* Reading credentials, as a list or singly at `/credentials/{id}`, is authorized by `GetVault`. The response never carries secret fields, which are write-only. The job can therefore check that a credential exists but cannot compare its secret value with the one that it sent.

*Interaction with guardrails.* The account denies `aws-external-anthropic:Create*`, `Delete*` and `Archive*` for automation roles. The job keeps working under that rule, since those patterns do not match `UpdateVault`. For the same reason the guardrail does not protect credentials from any role that holds `UpdateVault`. Where a role must be kept from all write routes under `/v1/vaults`, the deny lists `CreateVault`, `UpdateVault`, `ArchiveVault` and `DeleteVault`.